**Q: I got one entry wrong in our managed `enabledPlugins`. Did I just lose the setting for all our Claude Code plugins?**

Not on Claude Code v2.1.282 or later. An invalid entry in the managed `enabledPlugins` setting is dropped with a warning, and the other entries stay enforced. You lose the whole key in two cases: when the value isn't a map of plugin IDs, or when every entry in it is invalid. Either way, Claude Code drops it whole and warns you.

To see what was dropped, read the dialog that interactive sessions show at startup, check the stderr summary from a `-p` run, or run `claude doctor`.